**`sudo systemctl restart agent-proxy`**

This command restarts Claude Code's self-hosted Agent Proxy on its VM, which is the point at which an updated proxy changes version:

```bash
sudo systemctl restart agent-proxy
```

The restart carries two risks for runners. A runner that starts during the restart can fail to register and exit. If the proxy stays down longer than a runner's lease, that runner can exit and interrupt its sessions.